**Who can use channels without an admin switch**

Some Claude Code users can have events pushed into their sessions without anyone setting `channelsEnabled`, the managed setting that claude.ai Team and Enterprise organizations rely on to turn channels on. For these users, the plan-level step drops away and the per-session opt-in remains: start Claude Code with the `--channels` flag and pass the channel plugin you installed. Channels are still a research preview feature for them. The plans that work this way are Pro, Max, and Ultra.